**A warning appears before the first scan**

Omar, a front-end developer on a freshly set-up laptop, installs the Claude Security plugin in Claude Code to scan his repository for vulnerabilities. He opens the `/claude-security` menu and is greeted by a warning about Python, a language his project doesn't even use.

The plugin needs Python 3.9 or later, available on `PATH` as `python3`. When that condition isn't met, the `/claude-security` menu opens with a Python warning, which takes one of two forms. If no `python3` is found at all, the menu warns that Claude Security won't work until one is installed. If the first `python3` on `PATH` is older than 3.9, the warning names the version it found.

Omar can see which case he is in by reading the message or by running:

```
python3 --version
```